**When did Claude Code start flagging an oversized memory index at write time?**

Silent loss of memory entries, with no signal when the file was written, was the behavior of Claude Code releases before v2.1.210. In those releases, an index longer than 200 lines or larger than 25KB was simply truncated on the following load. From v2.1.210, Claude receives an error after a write that leaves the index over a limit. The file in question is the auto memory index, `MEMORY.md`.